The IT manager of an architecture firm gets two questions the same morning. Staff on the company's Team plan ask when they will get Claude's new way of coordinating work, and a partner with a personal Max subscription worries that the workspaces he already set up will break.

Anthropic's September 17, 2026 announcement of redesigned Claude projects covered both. It said access would expand over the coming week to more Claude Code users on Pro and Max plans. Updated projects across all of Claude, and on Team and Enterprise plans, would come after that, so the staff were in a later stage. For the partner, Anthropic said existing projects on Pro and Max plans would keep working as before, and that it would upgrade them as the rollout expands to chat and Cowork.